Attaching the same tab inventory to many browser results in a row does not repeat tab text in Claude's context. With the Claude API's browser use tool (`browser_toolset_20260801`), unchanged state is skipped on later results, so an executor can fill in `browser_state` blocks generously for free. The application's job ends at supplying that structured block of tabs; appending a hand-written tab summary to the result text is the wrong approach. The API builds and deduplicates the summary itself, as the `Tab Context` footer.